**Will another outcome evaluation follow in Managed Agents?**

In the Claude API's Managed Agents beta, unmet criteria with another revision ahead are reported as `needs_revision`, the one verdict that continues the evaluation loop. Evaluation stops for good in four cases. Met criteria give `satisfied`, and the session idles. An exhausted evaluation budget with criteria unmet gives `max_iterations_reached`, with one last acknowledgment turn before idle. A rubric that the grader finds inapplicable to the deliverables gives `failed`. A user interrupt during evaluation gives `interrupted`. The verdict is the `result` field of `span.outcome_evaluation_end`.